**From 8 tools to thousands**

A semantic search approach that is shown working on a handful of tools does not have to be modified when a Claude application's library reaches hundreds or thousands of them. A small example is simply easier to follow while learning how tools get discovered on demand through embeddings. For that reason, only 8 tools, split between Weather and Finance, appear in the Python code of the Claude Cookbook recipe "Tool search with embeddings".